A backend developer fixes bugs by pasting functions into a Claude conversation, copying the suggested patch into his editor, running the tests in a separate window and committing by hand. When a test fails, he pastes the error back and starts the loop again.

Code mode in the Claude desktop app, which is Claude Code, fits this work. It is a full development environment that runs inside the user's codebase, with terminal and git access, and it is built for developers writing and shipping software. Because it runs in the codebase, the project files, the terminal and git are all part of the environment where Claude works.

The desktop app's other two modes serve different needs. Chat is turn-by-turn dialogue for thinking with Claude, and Claude Cowork is for delegating multi-step work that ends in a finished output. For his bug fixes, he should choose Code.